# Two levels of status in `programs.efs`

Enterprise Frontier Safeguards (EFS) reports a customer's standing at two levels, and the levels use different vocabularies. A platform that offers EFS on Claude Platform sees both when it retrieves the customer's user profile with `GET /v1/user_profiles/{id}` and reads `programs.efs`. The API reference describes this object as `user_profile_efs_program` on `user_profiles`.

The outer level is `programs.efs.status` (`Programs.Efs.Status` in C# and Go). It takes one of three values: `pending`, `active`, or `rejected`. The inner level sits under `features`, the field that says what the approval covers. Every feature has its own `status`, limited to `active` or `inactive`. A feature is never `rejected`, and the overall status is never `inactive`.

The word `active` appears at both levels, which invites a mistake. Consider this object:

```json
{
  "status": "active",
  "features": {
    "data_retention_exemption": { "status": "active" },
    "cmek": { "status": "inactive" },
    "storage": { "status": "active" },
    "human_review_exemption": { "status": "active" }
  }
}
```

The combination is legitimate: a feature can become `inactive` while the overall status stays `active`. Here the customer is approved, yet one of the four features is off.

The two features that cover held resources show why the distinction matters. `storage` lets the customer's traffic use a bucket that the platform or the customer holds, and in this example it is `active`. `cmek` lets the traffic use an encryption key that the platform or the customer holds, and it is `inactive`. Code that looked only at the outer `status` would conclude that both were available. To decide whether the encryption key is covered, the code has to read `features.cmek.status`.